**Handoff note to the engineer taking over our Claude cost search**

You are inheriting an eval-driven search for a cheaper configuration of our Claude-powered app. Four habits keep its rounds interpretable.

Start from the baseline repeats. We ran the unchanged configuration several times before round 1, and those runs served twice. Their spread gave us the noise bar, the numeric size a delta must reach to be believed. Their transcripts gave us output-token share and turns per task for the round-0 diagnostic of the model×effort walk, in which combinations of model and effort setting are compared.

Move one lever per round, whether prompt, effort or model, and keep a frozen arm. That discipline lets you say which change caused a win or a regression.

Require predictions before measurement. The optimizer, which proposes each round, must give a point estimate and an 80% interval for every cell (each configuration to be run), on score and on cost alike. When results arrive, compare them with the intervals. After misses, shift the next round's intervals and widen them.

Insist on named falsifiers in the same proposal, worded as "if X happens, the lever is dead; say so". A measured search shows how the last two habits combine. Both of its round-2 cells came in just below the intervals that the optimizer had solved for. The optimizer said so and re-centered, and the falsifier it registered for round 3 was what cleanly exposed the prompt lever as giving no win.